An operations engineer deploys a nightly reporting agent to a new server. The job finishes, yet the report lacks the formatting that her add-on folder normally supplies. That folder was never copied to the new machine.

This matches how the Claude Agent SDK treats plugins, the local directories listed in the `plugins` option. If a plugin's path doesn't exist, the SDK skips that plugin and the session continues. A completed run therefore doesn't prove that every plugin loaded. The skipped plugin is absent from the `plugins` list in the init message, the system message whose subtype is `init`, so she prints that list in her Python job:

```python
import asyncio
from claude_agent_sdk import ClaudeAgentOptions, SystemMessage, query


async def main():
    options = ClaudeAgentOptions(
        plugins=[{"type": "local", "path": "./report-plugin"}]
    )
    async for message in query(prompt="Write the report", options=options):
        if isinstance(message, SystemMessage) and message.subtype == "init":
            print(f"Loaded plugins: {message.data.get('plugins')}")


asyncio.run(main())
```

She confirms that each configured plugin is named there.